**What can I actually learn by auditing Claude Tag through its API? My manager wants a one-paragraph scope.**

An audit through the Claude Tag API, a beta for Claude Enterprise organizations, answers three questions about your Slack deployment. The first is which settings apply in each channel. The second is where each value comes from: the channel, its workspace, or your Slack defaults, which are the organization-wide values set in claude.ai. The third is where each Claude Tag Bundle is attached. A Bundle is a named set of access, such as connectors and repositories.

With those answers you can check that Claude follows your policy. The API's lists leave out some access and some channels, so a full audit also includes a check in claude.ai.